Two factories of a furniture maker share one assembly-instructions assistant. One factory calls Claude through Amazon Bedrock (not bedrock-runtime), the other through Microsoft Foundry (hosted on Azure). The developer wants a single model whose handling of earlier reasoning is listed on both, and Claude Sonnet 5.6 was his first pick.

The relevant feature is preserved thinking: it determines whether a thinking block sent back from a previous turn is usable. In the Messages API, each of these two offerings lists four models, and three are common to both: Claude Opus 5.5, Claude Sonnet 5.5 and Claude Haiku 5.5. The fourth differs. Amazon Bedrock lists Claude Fable 5.1, while Microsoft Foundry (hosted on Azure) lists Claude Sonnet 5.6. His pick therefore appears on only the Azure-hosted side, and the shared choice has to come from the three common models.